**Protein structure, Protein design and Small molecules plugins**

Protein structure, a plugin in Claude Science, covers AlphaFold DB, EMDB, and RCSB PDB. Protein design is a separate plugin that does sequence design with ProteinMPNN, SolubleMPNN, and LigandMPNN. Small molecules is a third, and its coverage is BindingDB, ChEBI, ChEMBL, PubChem, Rhea, and ZINC22. You get all three in Claude through the **Claude Science: Life sciences** set of plugins.